The handler template in the listener-creator skill, part of Anthropic's Email Agent Demo, runs in three steps. It first applies a basic identity or sender filter and returns early on a mismatch. It then classifies the email with `context.callAgent()`, the AI analysis method. Finally it acts through context methods.

```typescript
// 1. Filter
if (!email.from.includes("example@email.com")) return;

// 2. Classify
const analysis = await context.callAgent<{ isUrgent: boolean; reason: string }>({
  prompt: `Is this email urgent?\nSubject: ${email.subject}\nBody: ${email.body.substring(0, 500)}`,
  schema: {
    type: "object",
    properties: {
      isUrgent: { type: "boolean" },
      reason: { type: "string" }
    },
    required: ["isUrgent", "reason"]
  },
  model: "haiku"
});
if (!analysis.isUrgent) return;

// 3. Act
await context.notify(`Urgent email: ${email.subject}\n${analysis.reason}`, {
  priority: "high"
});
await context.starEmail(email.messageId);
```